**My slowest async tool takes about ten minutes. After `end_turn` I give up waiting at five. Sensible default?**

Five minutes is too short. You're right to have a limit: when Claude ends its turn with async tool calls still running on the Claude API, your application sets its own cap on how long it waits for results. That cap should be longer than your slowest tool takes, so choose something above ten minutes. Otherwise you'd abandon work that was going to finish. When the limit does pass, end the calls, meaning those you first answered with `"status": "running"`. Until then, wait for a running call to have a result and send it in a `user` message.